**Q: Before committing, can't I just ask Claude Code in the same conversation to check its own work?**

A better check is a subagent code reviewer. The main agent, the one you've been working with, might carry bias from the session. A subagent looks at the codebase with a fresh pair of eyes and doesn't bring that bias along. The order in Claude Code's Commit step is this: test the changes yourself, confirm that you're happy with the results, and then run the subagent code reviewer before you commit. The reviewer comes in addition to your own testing.